The 16,384-token cap per turn in Anthropic's SWE-bench Pro runs affected Claude models differently depending on their effort setting. For Claude Opus 5.5, it cut off 2 attempts at `xhigh` and none at `low`, `medium` or `high`. For Claude Sonnet 5.5, it cut off no attempts at `medium` or `high`. For Claude Fable 5.2, it cut off 8 of the 463 attempts at `high`, which were counted as failures, and none at `low`.